**I've attached a dataset to Claude but have no idea what kinds of figures to request. Is there a good way to phrase the question?**

Ask Claude to propose the options. Lesson 33 of AI Fluency for Scientists, a beta course on Claude Academy, suggests sending this prompt in the chat where the file is attached:

```
What could you show me from this data that I might not know you can make? Give me three ideas, including 3D, animated or interactive figures. For each one, say what I would see that I can't see now.
```

The last sentence asks Claude to explain what each idea would reveal, which helps you pick the one that interests you most and ask Claude to build it.